**Q: Checking my understanding: in minutes drafted by the corporate-legal board-minutes skill, our CFO gets listed apart from the directors, and a banker who joined for one item is shown as attending only that item?**

Both points are correct. The board-minutes skill in Anthropic's claude-for-legal repository says that management attendees, such as the CFO, CAO or CTO, are typically listed separately from directors. Guests are recorded too: outside counsel by name and firm, along with investment bankers, auditors or other advisors. For any guest who attended only for specific agenda items, the skill has Claude note that the attendance was limited to that item, which is how your banker would appear.